**What the customer sees when a supplier does part of the work**

Only the finished-part price appears on the customer quote when an awarded supplier bid feeds into it. In the Claude for Manufacturing plugin's sample, Example Finishing bids 3.10 USD at 50 and 2.20 USD at 200 for black oxide. That name and those figures are kept internal and are left off the quote the customer receives. This limit governs any awarded bid that reaches `quote-build` as an outside-processing line, and it is set out in the bid-comparison reference of the `supplier-quote-request` skill.